Nobody on Martin's staff has ever opened a code editor. He heads corporate affairs at a utility, where the week goes to filings for regulators and reports for executives, and he wonders whether advice on rolling out AI is written with people like him in mind.

Anthropic's guide to deploying Claude Cowork, "Deploying Claude across your organization," names him as its reader in its first line: "You lead a team that doesn't write code." It then lists the work of such teams: contracts, decks, financial models, pipeline reviews, regulatory filings and executive reports. Two of those six items fill Martin's week. The audience follows from the product. Anthropic says that Claude Cowork brings to the desktop, for everyone else at a company, the agent capability that Claude Code gave developers at the command line.